A junior associate is sorting a data room. One folder holds 35 customer contracts, another holds 200 on similar paper, and a third mixes contracts, letters and board minutes. Which ones belong in the team's review software?

Anthropic's corporate-legal plugin answers through its ai-tool-handoff skill, which hands a diligence category to a bulk-review tool such as Luminance or Kira only when all three conditions hold. The category must have more than 50 documents, because below that it is faster to just read them. The target must be a clause type the tool is good at: change of control, assignment, exclusivity, MFN (most-favored-nation), termination or auto-renewal. The documents must also be reasonably uniform. The 35-contract folder fails on count and the mixed folder fails on uniformity. The 200 similar contracts qualify if the target clause is on that list.